Where does the token go? A developer adding itinerary suggestions to a campground-reservation app written in PHP has a Bedrock bearer token and is hunting through the standard client's settings for a field named after tokens.

The field to use is the ordinary API key option. When the standard Anthropic SDK client calls Claude in Amazon Bedrock, with its base URL set to `https://bedrock-mantle.{region}.api.aws/anthropic`, the bearer token is passed as the API key.

| Language | Standard client | Option for the token |
| --- | --- | --- |
| Python | `Anthropic` | `api_key` |
| TypeScript | `Anthropic` | `apiKey` |
| PHP | `Anthropic\Client` | `apiKey` |
| Ruby | `Anthropic::Client` | `api_key` |
| C# | `AnthropicClient` | `ApiKey` |
| Go | `anthropic.NewClient()` | `option.WithAPIKey()` |
| Java | `AnthropicOkHttpClient.builder()` | `.apiKey()` |
| Rust | `Client::builder()` | `.api_key()` |

The campground app therefore gives `Anthropic\Client` its token as `apiKey`. This path cannot sign requests with AWS SigV4; in PHP, `MantleClient` does that.